**Claude Managed Agents API rate limits**

The Claude Managed Agents API sets its request limits per organization and splits them by kind of endpoint. Create endpoints allow 300 requests per minute. Read endpoints allow 1,200 requests per minute. These two figures are not the only constraints on usage, because the organization's spend limits and its tier rate limits apply in addition to them.